**I normally just log in to the AWS website with my console credentials. Can Claude Code on Amazon Bedrock use that same login, so I don't have to create access keys?**

Yes. The `aws login` command signs you in through your browser using your AWS Management Console credentials and gives you temporary credentials:

```bash
aws login
```

It needs AWS CLI 2.32.0 or later, so check your version first, and your identity needs the IAM policy described in the AWS instructions for `aws login`. A session lasts up to 12 hours; once it ends, run `aws login` again. AWS recommends this method for people who access their account as the root user, as an IAM user, or through federation with IAM.